**Q: My understanding is that MCP is stateful, with capabilities agreed once up front for the whole connection. Still correct for the 2026-07-28 spec?**

That description doesn't match version 2026-07-28 of the Model Context Protocol (MCP) specification. Its base protocol has three key characteristics:

- Messages use the JSON-RPC format.
- Requests are stateless and self-contained.
- Capability negotiation happens per request.

Both parts of your picture need updating for this version. Each request stands on its own, and capabilities are negotiated request by request, so a single agreement at the start is the wrong model. When you build against 2026-07-28, design for self-contained JSON-RPC requests that each take part in capability negotiation.